`data` and `next_page` are the two top-level fields of a successful (200) response from List Memory Versions, the beta Claude API endpoint on Amazon Bedrock that lists a memory store's version history. `data` is an array of memory version objects, ordered newest first. `next_page` is an opaque pagination cursor whose value starts with `page_`, as in this line of the JSON body:

```json
"next_page": "page_N"
```

When no more results remain, `next_page` is `null` instead of a string.